Counting or storing the output of a Claude message batch in Go takes four steps: open a stream for the batch ID, defer its closing, iterate over the results, and check for an error when the loop is over. That last check is how the program learns whether reading went wrong. The Anthropic Go SDK method that opens this Message Batches API stream is `client.Messages.Batches.ResultsStreaming`.

```go
stream := client.Messages.Batches.ResultsStreaming(ctx, batch.ID, anthropic.MessageBatchResultsParams{})
defer stream.Close()
var seen []string
for stream.Next() {
    result := stream.Current()
    seen = append(seen, result.CustomID)
}
if err := stream.Err(); err != nil {
    log.Fatal(err)
}
fmt.Println(len(seen), "results read")
```